New York and Massachusetts are the two exceptions that Anthropic's claude-for-legal repository names to the adoption of the UTSA by most states: it says New York follows the common-law approach of Restatement of Torts § 757, and it points to MUTSA for Massachusetts. The same warning says that a DTSA claim needs an interstate nexus and that related common-law tort claims are not preempted uniformly. These cautions accompany the claim-chart skill's element template for trade secret misappropriation.